**My reviewers keep rewarding whichever Claude legal summary is shortest. Is that what conciseness means? And what does consistency add when we run a whole batch?**

Shortest is the wrong target. As a success criterion for Claude's legal summaries, conciseness means reducing the legal document to its essential points while losing no important details. A very brief sublease summary that leaves out the security deposit you needed would miss the second half of that definition.

Consistency applies when you summarize multiple documents. It asks that the model keep the same structure and the same approach in each summary. Conciseness can be judged on one output, while consistency shows up when reviewers look across several.